# Briefing: what the clinical-trial-protocol skill delivers and what it disclaims

**Subject.** The clinical-trial-protocol skill in Anthropic's anthropics/healthcare repository guides Claude through drafting trial protocols for medical devices or drugs.

**What the user receives at the end.** The closing output depends on the mode. After a Research Only run, Claude is told to display where the research summary was saved and offer to continue to the full protocol. After a Full Protocol run, it is told to congratulate the user, display the protocol's location and set out next steps. The skill also directs Claude to remind the user of the disclaimers.

**Status of the output.** By the skill's own statement, it provides a preliminary clinical study protocol, built on NIH/FDA guidelines and similar trials. The disclaimer names five things that the output is not:

1. An official determination or approval from the FDA or an IRB.
2. Medical, legal or regulatory advice.
3. A replacement for review by a professional biostatistician.
4. A replacement for an FDA Pre-Submission meeting.
5. A guarantee of regulatory or clinical success.

**The FDA meeting.** The Pre-Submission meeting in item 4 remains a requirement before a clinical study proceeds. Its form depends on the intervention: the skill identifies it as a Q-Submission for medical devices and a Pre-IND for drugs.